Extracting JSON from text, such as order details from an email, has been done in the Claude API by defining a tool and forcing Claude to call it, then reading the arguments. That pattern needs `tool_choice` type `any` or `tool`, and Claude Opus 5.5, Claude Fable 5.2 and the other models that reject forced tool use answer those types with a 400. When getting JSON was the forced call's only purpose, the replacement on these models is structured outputs, set through `output_config.format`.